**What "beta" covers in Linked billing, and which models take part**

Linked billing allows an app to bill Claude API requests to an organization that a customer has linked to it. The word "beta" applies to it at two levels, one contractual and one technical.

At the contractual level, Linked billing apps rest on Claude Platform OAuth, which is a Beta Service. It is prerelease software, provided under your agreement with Anthropic (the Commercial Terms of Service are one example) together with the Service Specific Terms. Endpoints, parameters and behavior can all change while the beta lasts, and the service might not be suitable for production use.

At the technical level, the feature is available in beta on the Claude API, and its beta header is `user-profiles-billing-2026-10-01`. The header isn't needed on every request. Only a request that sends `billing_policy` has to carry it.

Twenty models are supported, spread over five families:

| Family | Supported model IDs |
| --- | --- |
| Fable | `claude-fable-5-2`, `claude-fable-5-1`, `claude-fable-5` |
| Mythos | `claude-mythos-5-2`, `claude-mythos-5-1`, `claude-mythos-5`, `claude-mythos-preview` |
| Opus | `claude-opus-5-6`, `claude-opus-5-5`, `claude-opus-5`, `claude-opus-4-8`, `claude-opus-4-7`, `claude-opus-4-6`, `claude-opus-4-5-20251101` |
| Sonnet | `claude-sonnet-5-6`, `claude-sonnet-5-5`, `claude-sonnet-5`, `claude-sonnet-4-6` |
| Haiku | `claude-haiku-5-5`, `claude-haiku-4-5-20251001` |

Two of these IDs end in a date: `claude-opus-4-5-20251101` and `claude-haiku-4-5-20251001`. Opus has the widest coverage with seven IDs, and Haiku the narrowest with two. The oldest-numbered Sonnet on the list is `claude-sonnet-4-6`.